2027-01-22 is the date to note for code that relies on sampling control with the older of the two Opus models that still allow it. On Claude API version `2023-06-01`, `temperature`, `top_p` and `top_k` are accepted by the Claude 4.6 / 4.5 line. Three of its members are Opus 4.6, Sonnet 4.6 and Haiku 4.5. The fourth, which takes these parameters only until it retires on that date, is Claude Opus 4.5. None of the four accepts them under API version `2026-10-21`.